**What Claude Tag Is Inside a Channel**

Claude Tag brings Claude into the channels and threads where a team already does its work. A person uses it by writing to it, and the message reads like one sent to a teammate: it says in ordinary sentences what is needed.

Three properties describe how Claude Tag takes part in a channel.

*An account and tools.* Claude has its own account in the channel. It can also use the tools that the team has connected there, so a request made in that channel can draw on them.

*Context from reading.* Claude Tag is already able to read the channels it is in. When someone hands it a job, it begins from the team's context. A project lead who asks for a summary of the decisions made in a planning thread is asking about a conversation that Claude can read for itself.

*Notes about the channel.* Claude Tag keeps notes on how the channel works. These notes are built up collectively, because every saved correction adds to them, whichever member of the channel made it. If one colleague saves a correction about how the weekly update should be ordered, and a second colleague later saves one about which name the team uses for a project, both become part of what Claude has noted about that channel.

Each of the three properties is tied to a channel: the tools are the ones connected there, the context comes from the channels Claude is in, and the notes describe how that channel operates.